**How many dimensions can I group by at once in Claude's cost analytics? And why is `workspace_id` null in all my rows?**

The cap is five `group_by[]` dimensions per request on the Usage and Cost Analytics API (beta). Any dimension you leave out of the grouping comes back as `null`, so add `group_by[]=workspace_id` to see workspace values.

`/v1/organizations/analytics/cost` offers two more splits, `cost_type` and `token_type`, and neither uses up one of the five slots. The `description` grouping from the legacy cost report doesn't exist on this endpoint. Filters are shared: every filter works on both `/usage` and `/cost`, so you can apply the same narrowing to tokens and to dollars.